**Q: I'd love to add an "open the sending session" link next to peer messages in my UI. Does the TypeScript Agent SDK give me something to link to?**

Yes, use `fromSession` on the message's `peer` origin, the origin kind for messages from another Claude Code agent. It is the sender's host-openable session ID, which the sender's host sets so that your UI can link back to the sending session. It requires Claude Code v2.1.216 or later and is an optional field.

Keep it to navigation only. Like `from`, the value is sender-asserted, so it doesn't prove who sent the message and shouldn't drive a decision about the sender's identity.